# Troubleshooting: My Inference Hooks Server Denies a Request, but It Proceeds

**Applies to:** Inference hooks (Claude Enterprise organizations only), where Anthropic asks your AI security server for an allow or deny verdict on each governed request.

**Symptom:** your logs show a rejection, yet inference ran.

**Likely explanation:** Anthropic didn't receive a valid verdict. Anything other than HTTP 200 with a parseable verdict counts as a webhook failure, and your organization's failure handling setting then decides the outcome. Under **Allow the request**, the request continues without inspection.

Check these causes in order:

1. **An error status stood in for the deny.** A non-200 response is a failure. Send HTTP 200 with `{"action": "deny"}` in the body.
2. **The `action` value is wrong.** Only `allow` and `deny` are valid. A value such as `block` is treated as a webhook failure.
3. **The response is too large or compressed.** Anthropic reads at most 64 KiB of the body, and that body must be uncompressed. Look for a proxy that compresses responses.
4. **The endpoint redirects.** Redirects are not followed. Cookies are ignored as well, so nothing in the exchange can depend on them.

Some suspects can be cleared right away. A `deny_reason` over 500 characters is truncated and a malformed `reference_id` is dropped silently, but in both cases the deny stands. Extra fields are harmless too, because unknown fields in the verdict are ignored.

If the denied item was an upload, a different limit may explain the symptom. A deny on a file frame refuses that upload, so Anthropic neither stores the file nor passes that copy to Claude. It might not stop text that the app reads from the file itself and sends with the message.